A model-railway hobbyist builds an assistant that calls tools such as "set signal" and "switch track," each marked `strict: true`. She never sends a response format. Having read how schemas are cached for Claude's JSON responses, she assumes none of it concerns her tools.

It does concern them. Strict tool use, which is what `strict: true` on a tool turns on, runs through the same grammar pipeline as structured outputs, the Claude API feature that makes a response follow a JSON schema. Both therefore share one set of zero data retention terms, with eligibility classed as "qualified":

- Prompts and Claude's outputs are not stored.
- Only the JSON schema is cached, for up to 24 hours since last use.
- Restrictions apply to Covered Models.

For her railway assistant, the conversation isn't stored, but the schemas of the strict tools may be cached within that window.